# Choosing a Rendering Path in the Zoom Video SDK on Windows: A Decision Guide

The partner-built Zoom plugin in Anthropic's knowledge-work-plugins GitHub repository has a Windows concept page, "Canvas API vs Raw Data Pipe". It explains that the Zoom Video SDK can put video on screen in two distinct ways, and that the choice affects quality, performance and capabilities.

- **Canvas API (SDK-rendered):** the SDK draws the video into your window, identified by its handle (HWND).
- **Raw Data Pipe (self-rendered):** your code receives YUV420 frames and renders them itself.

**First question: does the app need frame-level access to the video?** If it does not, use the Canvas API. That is the plugin's default recommendation.

**Second question: which use case matches?**

| Use case | Recommended path |
|---|---|
| Standard video conferencing UI | Canvas API |
| Video grid/gallery layout | Canvas API |
| Simple video display | Canvas API |
| Custom video effects/filters | Raw Data Pipe |
| AI/ML video processing | Raw Data Pipe |
| Custom recording format | Raw Data Pipe |
| Video compositing | Raw Data Pipe |

**Third question: can the app live within the Canvas API's limits?** The plugin lists three: there is no access to raw frames, custom effects cannot be applied, and video cannot be processed for AI/ML.

In exchange, the plugin credits the Canvas API with the best quality, thanks to hardware-accelerated rendering, and with video free of artifacts. It says that subscribing takes 3 lines of code and that performance is better because no CPU-intensive YUV conversion is needed. The SDK also rescales the video automatically when the window is resized and handles the aspect ratio itself.